**I'm new to the Claude API and inherited an app that calls an older Claude model. Does Anthropic publish anything to help me upgrade, or do I work it out by trial and error?**

You don't have to guess. Anthropic's Claude Platform documentation includes migration guides, which are written for moving from previous Claude versions to the latest Claude models. Pick the guide that matches the model you are moving to, for example the Claude Sonnet 5.6 migration guide if Claude Sonnet 5.6 is your destination.

Three other references help along the way. The API overview gives detailed specifications, the Models overview has performance comparisons, and the Claude Platform release notes list API updates.